**I see two npm packages, `@anthropic-ai/sdk` and `@anthropic-ai/bedrock-sdk`. Aren't they just two names for the same thing?**

They are separate packages, and the difference is the route that your requests take to Claude. Choose `@anthropic-ai/bedrock-sdk`, the Anthropic SDK for AWS Bedrock, when you want to reach the Claude API through AWS Bedrock. Choose `@anthropic-ai/sdk`, the main Anthropic TypeScript SDK, when you want the direct Claude API at api.anthropic.com.

The two are related, since the Bedrock library extends the main SDK. In practice, an application that has to call Claude through Bedrock installs `@anthropic-ai/bedrock-sdk`, and one that talks straight to api.anthropic.com installs `@anthropic-ai/sdk`.